`get_analyst_rating`, `get_analyst_target_price` and `get_company_profile` are analyst and company tools that the Webull plugin for Claude includes. The plugin is listed in the Claude marketplace on claude.com and connects a Webull account to Claude. Analyst ratings and price targets are among the topics that its listing says a user can ask about in the chat.

```
get_analyst_rating
get_analyst_target_price
get_company_profile
```